**How to Take MCP SEP-3398 from Accepted to Final**

SEP-3398, the Release Cycle Updates proposal for the Model Context Protocol (MCP), was accepted on 2026-10-14. It is a Process SEP, so its reference implementation consists of contributor documentation and operational setup. Four pieces of work are required before it reaches Final status.

1. **Revise the guidance.** Update the current SEP guidelines and Working Group guidance to explain sponsorship, upstream submission, review scheduling, voting and transition handling.
2. **Publish the cycle documentation and the first calendar.** Include exact UTC deadlines and the review meetings. The proposal states its milestones in months to keep the timeline comparable, so the calendar is where contributors find precise deadlines.
3. **Set up the public tracking and name its owners.** Create the SEP review queue at `https://voting.modelcontextprotocol.io/p/seps`, publish the SDK readiness summary, assign maintainers to both, and record the initial release-manager appointments. The queue is public so that priorities and deferrals are visible. It works alongside Working Group review, which adds domain feedback and prototypes before a proposal uses Core Maintainer agenda time.
4. **Publish a release checklist.** It covers freeze scope, emergency approvals, SDK milestones, publication and handoff.

As the documentation changes, calendar, queue and assignments become available, link them from the SEP.

Two tasks are not part of this work. Protocol conformance tests are not needed, because Process SEPs are exempt from that requirement. A new publishing system is not needed either, since existing release tooling can continue to perform publication.